**Q: What goes into the downside scenario when Claude builds a valuation with the dcf-model skill?**

The downside scenario is called the Bear case, one of three cases (Bear, Base and Bull) in the dcf-model skill from Anthropic's financial-services GitHub repository. It is option 1 on the workbook's case selector. The skill describes it with five assumptions. Revenue growth is conservative, at the low end of the historical range. Margins either compress or show no expansion. The weighted average cost of capital (WACC) is higher, reflecting an increased risk premium. The terminal growth rate is lower, and capital expenditure (CapEx) assumptions are higher.